**Q: It's 3 a.m., I can't get a sign-on token, and an agent needs pausing. Will the server API key always work as a backup?**

It is the intended fallback, though not a guaranteed one. On a self-hosted Claude Managed Agents server, the server API key takes the place of a single sign-on token in two situations: when the server has no single sign-on, which is the default, and when you can't obtain a token. You send it in the `x-api-key` header of the pause request.

The catch is that the server's single sign-on settings can refuse the key. If yours do, you need the token of an administrator or of the agent's creator. Find out how your server is configured ahead of the next incident.